**The Dashboard tag of the Zoom Phone API**

Dashboard is a tag, or group of endpoints, in the Zoom Phone API, and it contains 11 operations. Every one of them is a GET request, and every path begins with `/phone/metrics/`. The group covers call logs, call QoS (quality of service), past call metrics, location tracking and emergency services. It is one of 47 tags in the Phone reference of the partner-built Zoom plugin in Anthropic's knowledge-work-plugins repository.

```
GET /phone/metrics/call_logs
GET /phone/metrics/past_calls
GET /phone/metrics/location_tracking
```